During testing, a greenhouse-monitoring assistant rewrote old sensor messages mid-conversation and saw no errors on Claude Haiku 5.5. Its developer concluded that the edits were harmless and now plans a move to Claude Opus 5.6.

Silence proves nothing here. Both models have preserved thinking and run the prefix check, which fails when `system`, `tools`, or an earlier message changed after Claude produced a thinking block. Whether a failure returns a 400 error depends on the model. With `prefix_mismatch_behavior` unset, and outside the Message Batches API, Claude Opus 5.6 returns a 400 error. Claude Haiku 5.5 has a possible 400 error: the request may be rejected, or the failing blocks may reach the model, get billed, and leave Claude working from reasoning about content that has since changed.

Defensive code handles both the 400 case and the no-error case.